An associate drafting a letter to the party that issued a subpoena wants to paste in the rule and case references from his client's Claude-generated memo to save an hour.

He needs to check them first. The memo template of the subpoena-triage skill in Anthropic's claude-for-legal litigation-legal plugin states that every rule reference, case, statute and regulation in the triage is AI-generated and unverified. Before anyone relies on a cite, especially in objections, a motion to quash or correspondence with the issuing party, the template calls for a verification pass against a legal research tool: Westlaw, CourtListener, Trellis, Descrybe or the firm's own platform. The pass covers three things: accuracy, good-law status and local variants. The template gives its reason directly: "Fabricated or misquoted citations in filed documents have resulted in sanctions." His letter is one of the uses it singles out.